Multi-image social templates in Canva, such as Instagram carousels and product grids, can have 3 or more image slots, according to the gotchas file of the canva-creator skill in Anthropic's small-business plugin. Any slot left unfilled silently renders Canva's stock landscape graphic of generic clouds and green hills. The design appears complete until the owner opens it. Because email rows skip Canva entirely in this skill, the warning applies only to social templates.